The shopping agent in Claude for commerce, an open-source blueprint for commerce agents on Claude, lives inside your app and connects to your systems through a single backend interface. You implement that interface over six kinds of service: catalog, cart, preferences, order, policy, and fulfillment. None of the interface's methods places an order or moves money.